`inferenceGatewayApiKey`, `inferenceAnthropicApiKey`, `inferenceBedrockBearerToken` and `inferenceAnthropicAwsApiKey` are Connection keys in Claude Desktop on 3P (third-party). In the app they are named Gateway API key, Claude API key, AWS bearer token and AWS API key, in that order. None of the four carries the Admin Console badge in the configuration reference, unlike most Connection keys. That badge marks the Admin Console as another kind of deployment that a key also works with.